`triggerCommit` is the GraphQL mutation that the `tres-data-collection-commit` skill uses to start a commit, meaning a run of on-chain data collection in Tres Finance. The skill, which ships in the TRES Finance plugin for Claude Code, runs the mutation through the `execute` tool of the TRES MCP. It declares two variables, `$balancesOnly: Boolean` and `$internalAccountIds: [ID]`, and asks for three fields back.

```graphql
mutation TriggerCommit(
  $balancesOnly: Boolean
  $internalAccountIds: [ID]
) {
  triggerCommit(
    balancesOnly: $balancesOnly
    internalAccountIds: $internalAccountIds
  ) {
    status
    message
    commitId
  }
}
```